**Keeping structured replies fast and inexpensive**

Fields that an app never reads still have a cost: asking Claude Opus 5 for them makes its replies take longer and cost more. A developer on the Claude API should therefore decide first what the app actually uses. A repair app that dispatches workers needs the apartment, the kind of worker, whether the job is urgent and a short description, and nothing else. Those chosen fields, each with its value type, make up the JSON schema that is sent for structured outputs.